**We already extract JSON from Claude on Amazon Bedrock with prompts. What do we gain, and what do we pay, by switching to tools?**

Tool-based structured output, where Claude returns data as the arguments of a tool call, brings four benefits. It is more reliable than prompt-based extraction. The structure is guaranteed to match your schema. You no longer need message pre-fills or stop sequences. And the tool schema provides built-in validation.

The main cost is complexity. You have to write detailed schemas for the data you want, and your code has to handle tool responses to pull the arguments out. If a quick setup is your priority, the prompt-based method still works well. When you need consistent, reliable structured output, tools are the better fit.